**What does Anthropic's enterprise guide say AI could change in a company within half a year?**

Anthropic's Enterprise AI Transformation Guide describes a vision of how an enterprise could look six months on, with three examples. Engineers could be shipping features 5x faster with AI pair programmers that understand the entire codebase. Customer service teams could resolve complex issues in minutes instead of days, with AI agents that learn from every interaction. Financial analysts could run sophisticated models that once required teams of quantitative experts. The guide presents these under the heading "The vision: Make AI your competitive advantage," as a picture of what could happen.